**Q: I look after our build pipelines and spend a lot of time working out why things broke. I heard the Claude Agent SDK cookbook's Observability Agent covers spotting failures and finding the cause. Is that accurate?**

Yes, both are covered. The Observability Agent, recipe 02 of the Claude Agent SDK recipes in Anthropic's claude-cookbooks repository, includes real-time monitoring through CI/CD pipeline analysis and failure detection. It also covers incident response with automated root cause analysis, and production workflow automation that runs from monitoring to actionable insights. The agent connects to external systems through the Model Context Protocol (MCP), using the Git MCP Server and the GitHub MCP Server. To run the recipe, you need a fine-grained GitHub token and Docker running.